Ohio and Maryland both lack a central Medicaid manual, according to the state Medicaid policy checklist in the fraud-detection skill of Anthropic's anthropics/healthcare repository. Ohio has no single manual. Its policy consists of the OAC 5160-xx rule chapters in HTML plus billing-guideline PDFs from ODM, and the `static/*` paths need a browser. Maryland has no manual hub. Its policy is the COMAR 10.09.xx regulation chapters, published as per-section HTML, along with scattered MDH manual and fee-schedule PDFs, and the command-line tool curl fetches them without a login.